**When does a Managed Agents session move on after custom tool calls?**

Picture an agent in Claude Managed Agents that has two calls to your application's custom tools outstanding, both of which block the session. You send one `user.custom_tool_result`, and the session still waits. It carries on only after the second call is resolved too, because all blocking calls must be settled first. If instead you see a status of `running` while a custom tool call is still unanswered, that is possible with async tools, which let the session keep going meanwhile.